# Design note: keeping a local copy of an organization's RBAC Roles

**Goal.** An internal dashboard needs a table of the RBAC (role-based access control) Roles in our Claude Enterprise organization. The data comes from the Claude API's List RBAC Roles endpoint, `GET /v1/organizations/rbac_roles`, which is part of an API that only Claude Enterprise organizations can use.

**Primary key.** The table is keyed on `id`. We considered `display_name` and rejected it. On a built-in role that field holds Anthropic's name for the access granted, and Anthropic may change it. Anything that must keep pointing at the same role stores the `id`, and the name is a label that each sync overwrites.

**Columns.** Each role arrives with `type`, `id`, `display_name`, `source`, `created_at` and `updated_at`. We drop `type` because its value is `"rbac_role"` for every role. The two time fields, which record creation and most recent update, are RFC 3339 datetime strings and are parsed into timestamp columns.

**Page size.** The `limit` query parameter is optional and falls back to 20 items per page. Its range is 1 to 1000. The sync job sets 1000 to reduce the number of requests.

**Paging.** A large page size does not remove the need to follow pages. After each response the job checks the boolean `has_more`. When it is true, the job sends the response's `next_page` token as the `page` query parameter of the next request. That token is an opaque cursor and may be null, so the job never parses it or builds one itself.